**Does a file check cover the Files API or Claude Code?**

*Files API uploads: do they hit my file check server? Claude Code?*

Don't rely on it. File checks (beta, Inference hooks, Claude Enterprise) send claude.ai uploads in chats and projects to your AI security server. Other products and screens aren't checked, or aren't always checked:

* Claude Code and Cowork
* Cloud sessions, including a chat that continues as one
* The new version of projects
* The Files API
* Claude Tag
* Claude in Chrome

One narrow case is covered: project documents that Claude Code or Cowork on a member's computer writes while signed in with the member's account.